**Which Claude model should I pick for summarizing contracts?**

*I'm starting a project that summarizes legal agreements through the Claude API. Should I go with the cheapest model and move up only if quality is bad?*

Work in the other direction. A legal summary has to be accurate, so Anthropic recommends beginning with Claude Opus 5.6, whose model ID is `claude-opus-5-6`. Run your agreements through it first.

Cost becomes the reason to look at something else. If your documents are very long, or you have a great many of them, and the bill worries you, try a smaller model such as Claude Haiku 5.5 (`claude-haiku-5-5`). Accuracy sets the starting point, and document size or volume is what justifies testing the smaller option.